**How to begin with the Google Merchant Center by Markifact plugin**

These steps show one reasonable order for a first session with Markifact's Google Merchant Center plugin for Claude.

1. **Know the parts.** The plugin contains a Markifact connector, which connects to api.markifact.com, and seven skills. Three of the skills appear in the steps below: `getting-started`, `google-merchant-center` and `google-merchant-center-audit`. The remaining four are `google-merchant-center-disapprovals`, `google-merchant-center-products`, `google-merchant-center-promotions-shipping` and `google-merchant-center-reports`.

2. **Learn the workflow.** New users, and anyone who wants guidance on how the plugin operates, can use `getting-started`. It explains selecting connections and accounts, working with files, and discovering and running marketing operations.

3. **Pick the account.** Any Merchant Center task can be started with `google-merchant-center`. The skill has two uses: choosing which Merchant Center account to work in, and pointing to the skill that matches the job, such as the disapprovals skill, the products skill, or the skill for promotions and shipping.

4. **Review the account as a whole.** For a broad picture, run `google-merchant-center-audit`. An audit examines the full Google Merchant Center account in one review, and the areas it covers include disapprovals, the quality of product data, and how prices compare with benchmarks.